**Q: A colleague told me Claude Tag can't do chunked S3 uploads through a federated AWS role at all. True?**

That's too broad. Agent Proxy, which signs Claude's AWS requests with the role's credentials, signs the uploads that the AWS CLI and SDKs send by default, including an upload sent in chunks with a checksum trailer. What it can't sign is an upload whose chunks the client signs one by one. The CLI and SDKs do that only when payload signing is turned on for the profile. In that case the request gets HTTP 502 with `injection failed`, and the reason text reads:

```
chunked signing (<mode>) is not supported through the proxy
```